**Superhuman Docs plugin for Claude: how many tools, and what do they cover?**

Its Claude marketplace listing shows 24 tools, meaning named operations the plugin provides. Twenty-one of them fall into four groups by the prefix of their names: three for documents, four for pages, four for content and ten for tables. The remaining three are general tools that belong to none of those groups: `tool_guide`, `name_match` and `url_convert`. Those three appear first in the list, ahead of the document tools. The listing gives each tool by name only, without a description of its parameters or behavior.